**I'm new to this and just want to see everything Claude Academy has. Can Claude give me a catalog, and will it show every lesson?**

Claude can, using the `list_content` tool from the Claude Academy connector. That read-only tool lists what is published on Claude Academy, Anthropic's free learning site at academy.claude.com. It does not include individual lessons by default, though: `list_content` adds them only on request. If you want the lessons themselves to appear in the listing, ask for them explicitly. Otherwise the list covers the published material with individual lessons left out, so a plain request will not show every lesson.